# Deciding whether to try the console on a self-hosted Claude Managed Agents stack

The console on a self-hosted Claude Managed Agents server is a browser view of your sessions. On the Docker Compose development stack it is optional, since the `ant` CLI can already chat with an agent. It requires single sign-on (SSO), and the release includes a mock sign-in provider for trying it out.

**Is your data disposable?** Go ahead only if it is. Whoever reaches the mock provider receives an administrator's token. Sandbox containers can reach it on Docker Desktop, and so can other machines on your network under some Docker Engine releases before 28.3.3.

**Is port 8080 free?** The mock setup needs it on your machine.

**If both answers are yes,** restart the stack from your Compose terminal:

```bash
export COMPOSE_FILE=docker-compose.yml:docker-compose.oidc.yml
docker compose up --build -d
```

That export is limited to the terminal where you typed it. Any new terminal for `docker compose` needs it again.

**What you get.** Browse to `http://127.0.0.1:8400/` on the same machine, click **Continue with SSO**, and choose **alice**, who is the demo administrator. Select **Sessions** in the sidebar and then your session. The view refreshes while the agent works, and you can message the agent from it.

**What changes afterward.** Server settings for this variant of the stack come from `compose.config.oidc.yaml`, so make your edits there and not in `compose.config.yaml`. Follow an edit with `docker compose restart cma-server`.